**LE Secure Connections bonding for Hardware Buddy devices**

LE Secure Connections bonding is what the Hardware Buddy BLE protocol reference (REFERENCE.md in anthropics/claude-desktop-buddy) says a device should require when it talks to the Claude desktop app. Two steps are involved. The device marks its Nordic UART Service (NUS) characteristics, along with the TX CCCD, as encrypted-only, and it advertises DisplayOnly IO capability. This is a recommendation, since the desktop app also connects to devices that don't request link encryption.